**Is there a built-in way to have Claude Code check my branch for bugs before I open a PR?**

Yes. Type `/code-review` at the Claude Code prompt, in the same session where you've been working:

```text
/code-review
```

Claude goes through the changes on your branch, hunts for correctness bugs, and reports the results back in your conversation. If you've seen people type `/review`, that's an alias of `/code-review`, so either name starts the same review. With nothing after the command, the review covers your current branch's changes. You can also point it at a pull request, another branch, a path, or a range of commits by typing a target.